**Why does Claude's mobile app ask for a language when I first tap the microphone?**

*I'm new to the Claude iPhone app. I tapped the mic and it wanted me to pick a language. Am I stuck with whatever I choose?*

You aren't stuck with it. The microphone icon starts dictation, the feature that turns your spoken prompt into text, and the first time anyone uses dictation in Claude for iOS or Claude for Android, they need to select a preferred language. The choice can be changed later in Settings: tap "Voice and dictation," then "Language" under Dictation, and pick another one. Keep in mind when choosing that dictation support for languages other than English is in beta.